**`BetaImageTransformationsParam`**

`BetaImageTransformationsParam` is an object in the Claude beta Messages API that configures the transformations the server applies to an image before the model observes it. Every key in the object names a condition that the server transforms images for, and the value under that key selects which transformation is applied. A key that is omitted keeps its default behavior. An empty object is equivalent to omitting the field. One place the type appears is the optional `transformations` field of `BetaMCPToolResultImageBlockParam`, where the following value has the same effect as leaving the field out:

```json
"transformations": {}
```